**Q: Where in the Claude Console do I hook up a Google Cloud Storage bucket for Enterprise Frontier Safeguards? And what if the option isn't there?**

Go to the Data retention page, choose **Organization** at the top, and click **Connect storage**. Confirm first that you're in the Anthropic organization whose workspaces will use the bucket. On Claude Platform, the dialog has you pick a provider, so select **Google Cloud Storage**. On Claude Models on Google Cloud (Anthropic managed), it doesn't ask for one.

This connects customer-owned storage, part of the Enterprise Frontier Safeguards (EFS) beta. Contact your Anthropic account team if **Connect storage** is missing or unavailable, or if **Google Cloud Storage** is marked **Not available yet**.